One path serves both for adding a workspace to a telemetry destination and for taking it off again: `/v1/organizations/telemetry_destinations/{destination_id}/workspaces/{workspace_id}`. The HTTP verb decides the action. A `POST` adds the workspace and yields `BetaTelemetryDestinationWorkspace`, while a `DELETE` removes it and yields `BetaDeletedTelemetryDestinationWorkspace`. The Anthropic Rust SDK exposes these beta calls as `add(WorkspaceAddParams)` and `remove(WorkspaceRemoveParams)` on `client.beta().organization().telemetry_destinations().workspaces()`.

```rust
// params: WorkspaceRemoveParams
client
    .beta()
    .organization()
    .telemetry_destinations()
    .workspaces()
    .remove(params)
    .await
// returns BetaDeletedTelemetryDestinationWorkspace
```